# Version reference: request rejections that newer Claude Code releases handle

Several HTTP 400 errors in Claude Code behave differently depending on the installed version. Compare your version with this table before you look for other causes.

| Version | Error concerned | Behavior |
| :- | :- | :- |
| v2.1.290 or later | `Request rejected as unprocessable by the model` | Claude Code can strip older images and documents from the refused request and resend it. |
| Before v2.1.302 | `Extra inputs are not permitted`, naming `diagnostics` | The error could appear with no gateway in the path. |
| v2.1.304 or later | `context_management: Extra inputs are not permitted` | Claude Code sends the request once more without that field. |
| v2.1.305 or later | `Extra inputs are not permitted`, naming `defer_loading` or `tool_reference` | Claude Code sends the request once more without tool search fields. |

Before v2.1.290, a session that had gathered hundreds of images could hit the unprocessable error on every turn.

The two retry thresholds for `Extra inputs are not permitted` are one release apart, so the field named in the message matters. On v2.1.304 a `context_management` rejection is retried, which was not the case on earlier versions. A rejection that names `defer_loading` or `tool_reference` needs v2.1.305. In both cases the remedy is to update, which you can do with `claude update` in your shell.

The `diagnostics` case had a specific trigger. It showed up when a session had already used the Anthropic API and then moved to Amazon Bedrock or Google Cloud's Agent Platform without being restarted. Running `/setup-bedrock` in a second Claude Code window, for instance, moves a session that you left open to Bedrock. On versions before v2.1.302, run `/clear` in the affected session or restart it.